Anthropic's 2026 Agentic Coding Trends Report titles its Trend 2 "Single agents evolve into coordinated teams." The prediction is that organizations in 2026 will be able to harness multiple AI agents acting together, taking on task complexity that was difficult to imagine just a year earlier. The report forecasts that multi-agent systems will replace single-agent workflows, with organizations adopting setups that maximize performance gains through parallel reasoning across separate context windows.